To renew a Zoom access token ahead of its expiry, a client can treat the last 5 minutes of the token's life as a buffer. If no expiry has been recorded yet, or the clock has entered that buffer, the client fetches a new token and stores its expiry time. A socket that already exists is then closed and reopened with the new token. The Zoom plugin's `connection.md` guide in anthropics/knowledge-work-plugins implements this as `refreshTokenIfNeeded()` on `ZoomWebSocketClient`, whose key lines are:

```javascript
const bufferTime = 5 * 60 * 1000; // 5 minutes before expiry

if (!this.tokenExpiry || now >= this.tokenExpiry - bufferTime) {
  // ...
  if (this.ws) {
    this.ws.close();
    await this.connect();
  }
}
```